# Code review: upgrading a service to Anthropic Go SDK 2.27.0

The pull request moves a Go service from anthropic-sdk-go 2.21.0 to 2.27.0 (2026-12-22). Review comments follow.

**Plugin scan check**

```go
if reason == "credential-exposure" {
```

Here `reason` holds a plugin's `content_scan.reason`. Version 2.22.0 (2026-12-14) turned that field into an enum with snake_case values, so this branch silently never runs. The value to match is `credential_exposure`.

**MCP tool results**

The loop over `mcp_tool_result` content treats every item as text. Version 2.25.0 (2026-12-18) added images in Model Context Protocol (MCP) tool results, and in the beta types each item is now a text block or an image block. Check each item's type. The header to send is `mcp-client-2026-11-21`, in place of the earlier MCP beta headers.

**Refusal logging**

The logger reads refusal fields straight from the beta `stop_details`. Version 2.27.0 made it a union of several types when it added resumption (the `resumption-2026-10-08` beta plus `resumption`, which continues a response that stopped at a limit) and `server_timeout_minutes` (how long the server works on a request). Test the type before reading refusal fields.

**Telemetry health**

The dashboard reads this path:

```
delivery_health.last_error
```

Since 2.24.0 (2026-12-16), which removed deprecated fields from beta telemetry destinations, the path is `delivery_health.traces.last_error`. The same move applies to `last_error_at` and `last_success_at`.

**Webhook handler**

The handler keys on `data.id`, which 2.22.0 deprecated. Use the named resource ID in the event data, such as `session_id`.